**Header mismatch or credential gap when a flagged message stays missing**

Retries haven't helped, and one flagged message still returns 404 from the Safety Cases API on Claude Platform. Ask whether the message was originally sent with a user profile, because your credential may be unable to read such messages. A mismatch between the read request and the message can also make the error last, and the header to compare with the message is `anthropic-user-profile-id`.